A finance systems engineer sits down to fill in the instructions for a Claude Code plugin skill and isn't sure who she is writing for. Should it read like a handbook for a new human hire?

The skill-development skill in the plugin-dev plugin names the reader in Step 4, editing the skill: another instance of Claude. That holds whether the skill is newly created or already exists.

The advice that follows is to focus on information that is both beneficial and non-obvious to Claude. It points to three kinds of content that help another Claude instance carry out the tasks more effectively: procedural knowledge, domain-specific details and reusable assets. For the engineer, her team's own procedures and financial schemas are the kind of material that fits.